Marta runs a small pottery studio with its own website, and two things bothered her in the same week. A student mentioned that Claude had quoted an outdated page from her site while searching the web. Then a stranger sent her a publicly shared Claude conversation containing material she found objectionable. She assumed she could do nothing about either.

Anthropic gives her a route for each, depending on her role. As a site owner, Marta can control what shows up in Claude outputs that use web search, for example by removing the page from her site. As a user or simply a member of the public, she can report problematic content, whether another user shared it publicly or she received it herself in a Claude output. For the shared conversation, she can use the "report" button on it or Anthropic's standalone reporting form.